Two different parts of a Claude API exchange can be held to a schema. To control the format of the response Claude writes, a developer sets `output_config.format`, and that feature is named JSON outputs. To get guaranteed schema validation on the names and inputs of the tools Claude calls, a developer adds `strict: true` to the tools, which is known as strict tool use. Together, these two features make up structured outputs on Claude Platform.